The source attribution rule of the use-case-triage skill, in Anthropic's ai-governance-legal plugin (claude-for-legal repository), applies whenever a classification of an AI use case depends on citing a regulation, statute, rule, directive, standard or guidance. Claude must tag each such citation. No untagged regulatory citation may appear in the triage reasoning, the red-line explanation or the conditions list. The skill gives its reason: a triage that says "Art. 22(1)" without a tag is exactly where a fabricated pinpoint slips past the reader.